Priya leads a regional sales team, and her managers keep sending spreadsheets to one overworked analyst with questions like "what's driving Q1 revenue?" She wants them to ask in Slack, where they already talk, and get a written answer in the same conversation.

The Claude Cookbook recipe "Build a Slack data analyst bot with Claude Managed Agents", published April 8, 2026, builds this in Python. It takes the Claude Managed Agents data analyst agent created in the notebook `data_analyst_agent.ipynb` and wraps it in a bot written with Bolt for Python, Slack's official framework for building apps. A manager mentions the bot, types a question and attaches a CSV:

```
@databot what's driving Q1 revenue? [sales.csv]
```

The bot posts a narrative report back to that Slack thread. Running it requires a Slack workspace, and the analyst notebook has to be run first.